Every time the developer behind a hotel chain's guest-request system adds a new AI agent, he has to edit the existing agents so they know to call it. He would like a maintenance agent to begin picking up broken-heater reports without his touching the others.

The message bus pattern, one of five in Anthropic's post "Multi-agent coordination patterns" (April 10, 2026), addresses this. Agents interact through two primitives: publish and subscribe. Each agent subscribes to the topics it cares about, and a router delivers the messages that match. In his case, the intake agent would publish an event on a maintenance topic, the new agent would subscribe to that topic, and the router would carry the message between them. Anthropic notes that new agents with new capabilities can start receiving relevant work this way without rewiring existing connections.